A backend developer for a bike shop gave his assistant two functions, one that checks stock and one that looks up repair slots. He wrote his own loop that spots each tool request, runs the function and sends the result back. His conversations already live on the server, and he would like to delete that loop.

The Anthropic Go SDK can run the tool loop for him over a message thread, the beta feature that keeps a conversation on the server so that each request sends only new messages. He calls `thread.NewToolRunner(tools)` on the thread he created with `client.Beta.Messages.NewThread(...)`. When a thread is used with a tool runner, credentials and MCP servers should be set on the thread at creation, not per call.